**Q: What goes into an MCP working group's quarterly update? Does anyone actually look at it?**

A working group in the Model Context Protocol (MCP) project covers five topics in each quarterly update:

- progress against the group's deliverables
- blocked items and escalations
- membership changes
- upcoming priorities
- resource needs

Core Maintainers may take the update up at their meeting. That is their option, so discussion of any particular update is not guaranteed. An escalation here means a matter that the group passed to Core Maintainers, for example after a formal vote failed to settle it. The update is posted as a document in the group's GitHub Discussions category at the end of January, April, July and October.